Days instead of months is the shipping time for customer features that an Anthropic case study claims for one company's AI strategy. Two other outcomes are claimed alongside it: people who are not engineers are able to contribute to development, and complex technical challenges become manageable. The case study covers the use of Claude Code, Anthropic's AI coding tool, at Rakuten, and the strategy is the one Rakuten calls "AI-nization."